**Troubleshooting: No Merge Organizations Section in claude.ai**

*Symptom.* While assembling a Compliance API sandbox, you open **Organization settings** in claude.ai, go to the Organization and access page, and find no **Merge organizations** section.

*Background.* That section links a Claude Enterprise organization with a Claude Console organization under a shared parent. One Claude Enterprise parent can hold many linked claude.ai and Claude Console organizations, for example one for production and another for staging. Identity, SSO, and SCIM are common to all of them; billing, members, projects, and API keys stay with each organization.

*Conditions to check.*

| Condition | Effect on the section |
| --- | --- |
| The organization has no parent organization | Does not appear |
| The organization has no verified domain | Does not appear |
| The organization is a hybrid deployment | Hidden |
| The parent is enrolled in Centralized Management | Hidden |

A missing domain verification is fixed through the **Verify your domain(s)** step of single sign-on (SSO) setup. Also confirm the account in use, because linking is done while signed in as the primary owner of the Claude Enterprise organization.

*Earlier steps to confirm.* Linking is the third of three setup steps. The first is the Claude Enterprise side: your Anthropic representative sets up the sandbox organization, or, on an existing Claude Enterprise organization, the primary owner can enable the Compliance API directly in claude.ai. The second is a Claude Console organization that you create yourself at `platform.claude.com`, using the same email address.